`output_config.format` is the new location of the Claude API parameter formerly named `output_format`, used with structured outputs, the feature that guarantees schema conformance for Claude's responses. The move happened on January 29, 2026, when structured outputs left beta on the Claude API. Existing beta users were allowed to keep using the beta header during a transition period.